**Mixing local and Claude sessions in one app**

*Our travel app has quick little text tasks that people use on planes, plus a heavy research mode. I assumed we had to commit to one model and write a second code path for the other.*

You can use both through the same API. In Apple's Foundation Models framework, the on-device model is fast, private and usable offline, though sized for lightweight work, which fits the in-flight tasks. Research mode suits Claude, the choice for larger context, frontier reasoning, or server-side tools such as web search and code execution.

With Claude for Foundation Models (beta Swift package, OS 27 betas), switching means passing a different `model:` argument:

```swift
let claude = ClaudeLanguageModel(name: .opus5_5, auth: auth)
let session = LanguageModelSession(model: claude)
```

Here `.opus5_5` selects Claude Opus 5.5.